A worktree you created yourself is left on disk when you delete a Claude Code background session that you started from inside it. A git worktree is a separate checkout of the repository, and in this case keeping or removing it is your decision. The rule holds for both deletion methods: pressing `Ctrl+X` twice on the row in agent view (the research-preview screen opened with `claude agents`) and running `claude rm <id>` in the shell.